**I've installed a few Claude marketplace plugins before. My understanding is that AgentsVerify comes with a single connector. Is that right, and where does it connect?**

That's correct. The AgentsVerify plugin's page in the Claude marketplace on claude.com shows one item under "What's included," and that item is labeled as a connector. The connector is named Agentsverify, written with a lowercase "v," unlike the plugin's own name, AgentsVerify. It connects to the host `api.agentsverify.dev`, an address on the `.dev` domain. AgentsVerify itself is described in its listing as a way to verify email lists before outreach, in order to reduce bounces and keep more valid contacts, including on catch-all domains.